**We're setting up a subsidiary that is its own legal entity and pays its own bills. Is a new Workspace in our Claude Console organization enough?**

For that situation, look at creating a separate Claude Console organization. A Workspace lives inside an existing organization and separates API resources by use case. A different legal entity or separate billing are the typical reasons to need a fully separate organization. The new organization is independent of your current one and has its own members, its own billing and its own Workspaces. Creating it takes a work email address that isn't already registered with Anthropic.